# Review Notes: A Client Plan for MCP Tasks

A developer is adding support for MCP Tasks, the Model Context Protocol extension in which servers return a pollable task handle for slow work. The proposed plan reads:

> 1. Keep a list of slow tools and flag each call to them as a task request.
> 2. For tools not on the list, hold the connection open until they finish.
> 3. Keep task IDs in memory, and resend the original `tools/call` after a restart.
> 4. When the user clicks Stop, send `tasks/cancel` and display "Stopped".

**Item 1: remove the list.** MCP Tasks are server-directed. For each request, the server decides whether a task gets created. The client opts in once through the extension capability and needs no per-request flag or per-tool warmup. The client's job is to handle whichever shape arrives, the final result or a task handle.

**Item 2: do not plan around long waits.** A blocked call ties up its connection for as long as the operation runs, and the timeouts imposed by many clients and transport intermediaries make that impractical past a few seconds. Tasks exist to avoid such long-lived connections.

**Item 3: persist the ID.** A task ID is a durable handle. After a disconnect or restart, the client can pick up polling with that same ID, so resending the call is unnecessary. An ID held only in memory is lost in a restart, which throws away the crash resilience that makes tasks suitable for mobile clients and intermittent networks.

**Item 4: change the label.** Sending `tasks/cancel` is allowed at any time, but cancellation is cooperative. The server acknowledges the intent and has no obligation to stop the work. Show "Cancellation requested" and check the actual status with `tasks/get`.